# Wait or act? A guide to access failures in Claude Code

Credential, certificate and rate-limit failures get different treatment from Claude Code's automatic retries. The type of failure tells you whether to let the retries run or to step in.

**A temporary 429 throttle: let Claude Code retry.** Temporary throttles are retried automatically. With a claude.ai subscription sign-in, that covers throttles that lack the plan's quota headers, which were retried only for API key and Enterprise sign-ins before v2.1.199. A gateway's spend-limit `429` is the exception. It isn't a throttle, so it isn't retried.

**A `401` or `403` while an `apiKeyHelper` script supplies the credential: let Claude Code retry, then check the script if it's named.** Whether the status comes from the Anthropic API directly or through an LLM gateway, Claude Code runs the script again and retries with the fresh output, using the full retry budget. If the script itself fails on that re-run, you see "Your apiKeyHelper script is failing" instead.

**Cloud credentials: re-authenticate.** An expired or missing Google Cloud credential on Google Cloud's Agent Platform, or AWS credentials that fail to load on your machine, leads Claude Code to discard its cached credentials and retry up to two times. It then reports the error so that you can re-authenticate right away. Before v2.1.228, a failing Google Cloud credential went through the full retry budget first.

**TLS certificate validation: fix the setup.** Most of these failures, such as those from a TLS-inspecting proxy, a missing `NODE_EXTRA_CA_CERTS` bundle or an expired certificate, are reported on the first attempt with no retry. Before v2.1.199 they consumed the whole budget. Transient TLS conditions, a handshake timeout for example, are still retried.